Why would a lower setting sometimes out-think a higher one? Run-to-run variation is enough to cause it. Anthropic observed this on Claude Opus 5.5, where a single run at `high` used less thinking than every run at `medium` on the same prompt. A lone result can therefore put two levels in a misleading order. The remedy is a large set of prompts with averaged results, which is how Claude API effort levels should be compared.